Agents for Amazon Bedrock was a feature available in preview as of September 28, 2023, the day Anthropic announced that Claude was generally available on Amazon Bedrock, a fully managed service giving Amazon Web Services (AWS) customers access to foundation models. The feature could orchestrate and perform API calls using AWS Lambda functions. Anthropic said in that announcement that its own team had been instrumental in developing it.